**Code review question: a colleague's pull request starts Claude Managed Agents sessions through the SDK, and the string "beta header" or anything like it appears nowhere. Should I block the merge?**

Not for that reason. Claude Managed Agents is in beta, and each request to one of its endpoints does need a beta header, but the SDK sets it automatically. The `ant` CLI (command-line interface) does the same, so shell scripts built on `ant` need no handwritten header either.

The case to flag in review is code that bypasses both tools and sends raw HTTP requests. Those requests have to carry the header explicitly:

```
anthropic-beta: managed-agents-2026-04-01
```

For raw calls, a feature whose documentation page gives different header instructions follows that page instead.